# Workspaces of a telemetry destination in the Anthropic Go SDK

The Anthropic Go SDK (anthropic-sdk-go) exposes organization telemetry destinations through the beta service `client.Beta.Organization.TelemetryDestinations`. Nested under it is another beta service, `Workspaces`, which deals with the workspaces of one destination. It has three methods: `List`, `Add` and `Remove`.

`List` starts from the destination. Its arguments are a context, a `destinationID` string and `anthropic.BetaOrganizationTelemetryDestinationWorkspaceListParams`, and it sends GET /v1/organizations/telemetry_destinations/{destination_id}/workspaces. The result is a `*pagination.PageCursor[anthropic.BetaTelemetryDestinationWorkspace]`.

```go
// listParams is an anthropic.BetaOrganizationTelemetryDestinationWorkspaceListParams
page, err := client.Beta.Organization.TelemetryDestinations.Workspaces.List(ctx, destinationID, listParams)
```

`Add` and `Remove` start from the workspace. Both address /v1/organizations/telemetry_destinations/{destination_id}/workspaces/{workspace_id}, with POST for `Add` and DELETE for `Remove`. Although that path holds two identifiers, the one positional string in either signature is `workspaceID`.

```go
added, err := client.Beta.Organization.TelemetryDestinations.Workspaces.Add(ctx, workspaceID, addParams)
removed, err := client.Beta.Organization.TelemetryDestinations.Workspaces.Remove(ctx, workspaceID, removeParams)
```

In these calls `addParams` has the type `anthropic.BetaOrganizationTelemetryDestinationWorkspaceAddParams` and `added` is a `*anthropic.BetaTelemetryDestinationWorkspace`. For the removal, `removeParams` is an `anthropic.BetaOrganizationTelemetryDestinationWorkspaceRemoveParams` and `removed` is a `*anthropic.BetaDeletedTelemetryDestinationWorkspace`.

The page type of this `List` is not shared by every list method under `client.Beta.Organization`. The beta method `client.Beta.Organization.Webhooks.List`, which takes `anthropic.BetaOrganizationWebhookListParams` and sends GET /v1/organizations/webhooks, hands back `*pagination.Page[anthropic.BetaOrganizationWebhookEndpoint]`. A helper declared to accept a `pagination.PageCursor` value fits the workspace list, but it does not fit the webhook list.